**Q: Socket MCP server in Claude: what does it check a package for?**

Four areas, according to the Socket plugin's listing in the Claude marketplace. The server, which is built on the Model Context Protocol (MCP), automatically evaluates packages for:

- Vulnerabilities and malware
- Supply chain risks
- Code quality and maintenance
- License compliance

The evaluation therefore reaches beyond security flaws. Two of the four areas concern threats, namely vulnerable or malicious code and risks in the supply chain. The other two concern the quality and upkeep of the package's code and its licensing.